A hobbyist is building a reader for photos of product labels, and he displays every enlarged picture that his tool returns to Claude. The display code works until one call fails, and then it breaks because it treats text as if it were a list of dictionaries.

The cause is the shape of results from the Anthropic Python SDK's beta tool runner (`client.beta.messages.tool_runner`), which executes Claude's tool calls. In the Claude Cookbook zoom-tool notebook, a successful zoom yields a list of content blocks, whereas an errored tool call carries a plain string as its `content`. Only successful zooms have images to show, so the code tests the type first:

```python
peek = runner.generate_tool_call_response()
for tool_result in peek["content"] if peek else []:
    if isinstance(tool_result["content"], list):
        show_tool_result(tool_result["content"], show_text=False)
```

`generate_tool_call_response()` returns the cached tool_result message that the runner sends next, and `show_tool_result` is the notebook's helper for printing text blocks and displaying image blocks.